An identity administrator at a university inherits an Entra app registration from a predecessor. He wants staff on both Windows and Mac laptops to sign in through the system account picker, and he is unsure which of the listed redirect addresses belong there.

The registration serves the local Microsoft 365 connector in Claude Desktop on 3P. What he wants is brokered sign-in, where the OS identity broker handles the Microsoft sign-in instead of a browser. It has two conditions. Each device must meet the broker's device requirements, and the local-mode app registration must have the broker redirect URI for every operating system he deploys to, in his case both Windows and macOS.

While reviewing **Authentication**, he finds `msauth.com.anthropic.claudefordesktop.helper://auth` in the list. He removes that entry, because Claude Desktop does not use it.